**OK, I've got my Google OAuth client ready, but I've been clicking around claude.ai and can't find where to register the BigQuery server for our Claude Desktop users. Where is it?**

It lives in the Enterprise Admin Console, which you reach at claude.ai under **Organization settings**. For Claude Desktop on third-party inference, the path is:

1. Under **Desktop 3P**, open the **Connectors** page.
2. Find **Managed MCP servers** and click **Add → Blank**.
3. Fill in the entry for the Google MCP server, for example BigQuery at `https://bigquery.googleapis.com/mcp`, with your client's ID and secret.
4. Click **Save changes**.

After the save, users' apps pick up the new entry through Claude Desktop's configuration updates.